Managing users in a Claude Console organization takes the `admin` role, which also includes everything the four other organization roles allow. Narrower needs map to narrower roles: someone who handles API keys fits `developer`, someone who handles billing fits `billing`, and someone who works in Claude Code fits `claude_code_user`. A person who only needs the Playground gets `user`. All five roles include Playground access, so they differ only in what comes on top of it.